**Four beliefs that distort Claude API latency work**

*"The request came back sooner, so the change worked."* A stopwatch reports seconds and nothing else. Whether Claude's answers are still good is a separate question, and only the project's eval (its quality test suite) answers it. A shorter system prompt that was timed on a single request has shown a speed effect at most. It still has to meet the eval before anyone calls it a win.

*"The difference was tiny, so the change does nothing."* Two runs of identical code don't produce identical timings. When the gap between the old and new versions is smaller than that run-to-run variation, the honest verdict is "can't tell". The change may help, hurt or be neutral, and the experiment was unable to separate those cases. Recording it as "no change" claims more than was observed.

*"One run gives us the number."* A single run is indicative, and the write-up should use that label. Any before-and-after comparison also says how many tasks and how many runs produced it, so a reader can judge how much weight it bears.

*"Three savings can be summed."* The effects of several changes on one workload don't simply add. Each change is first tested alone against the current setup. The ones that helped are then tested together, and that combined measurement is the one that describes the combination. Where many levers compete, or where model choice and the effort setting are among the candidates, a search over configurations fits better than trying changes one by one.